# Runbook: a Claude Code update went wrong

Use this runbook when Claude Code was working and an update, automatic or manual, left it in a bad state. Find the symptom and apply its action.

**Symptom: red text in the session footer reads `Auto-update failed · Run claude doctor`.**
Action: from your shell, run

```bash
claude update
```

**Symptom: `Release verification failed for Claude Code`.**
Action: repeat `claude update` or `claude install`.

**Symptom: the download breaks off**, with `The connection dropped while downloading the update` or `Download timed out: exceeded the total deadline`.
Action: try the update again, or set your proxy.

**Symptom: nothing happens.** `claude update` shows `Checking for updates` and then hangs, or `claude doctor` hangs without any output.
Action: a directory is sitting at a shell config path; move it.

**Symptom (Windows): the command vanished right after the update.** You see `'claude' is not recognized` or `Couldn't start C:\Users\you\.local\bin\claude.exe`.
Action: restore `claude.exe` from its backup. If `Couldn't start` shows up without a recent update, use the fix written in the message. Should `where.exe claude` answer `INFO: Could not find files for the given pattern(s).`, check whether Claude Code is installed.

**Symptom (Homebrew): `Cask 'claude-code@latest' is not installed`.**
Action: upgrade the cask that you did install. The other Homebrew message, `Cask 'claude-code' is unavailable: No Cask with this name exists`, is fixed by updating Homebrew.

**Symptom: a running session shows `Bus error` or `oh no: Bun has crashed`.**
Action: keep the Claude Code executable readable.